A product owner facing a steering meeting asked whether a disappointing verification result could be worded more gently before she shared it.

The `/code-modernization:modernize-verify` command in the Code Modernization plugin rules that out. After the proof pack is built (`VERIFICATION.md` and `VERIFICATION.json`), Claude shows the user the verdict per module, the reasons word for word, and, for a rewrite, the P0 rule table. It also shows any folder listed as test tooling, meaning one that holds only test code and its build files and is not judged. Last come what the proof does not prove and the blank sign-off block.

Claude is told not to soften a reason or change a verdict, which a script computes. If Claude thinks one of the rules is wrong, it says so and leaves the file as it is.